# FAQ: surprises when using Claude Code with the Claude in Chrome extension

**I pressed Esc on a startup dialog and Claude Code never mentions Chrome now. Why?**
In the "Claude in Chrome extension detected" dialog, Esc counts as **No, keep browser tools off**. That answer turns off the **Enabled by default** setting and ends the offers to set up Chrome. Choosing **Yes, use my browser** would have turned the setting on and connected that session. Use `/chrome` to change the answer for later sessions.

**Where can I see which browser tools exist?**
Run `/mcp`, pick `claude-in-chrome`, and choose **View tools**.

**Why did Claude act on a site without the extension's per-site check?**
Normally you approve a site when Claude Code asks. In auto mode, though, the extension can skip that check for a call that the classifier has itself approved. It can't do so if your permission rules deny any site to Claude in Chrome.

**Why am I prompted for a new tab in plan mode?**
Plan mode asks before Claude opens a tab or records a GIF. It also asks for `tabs_context_mcp` with `createIfEmpty` set, and for a `browser_batch` call that includes any of these actions. The new-tab and GIF calls skip the prompt in an interactive CLI session when bypass permissions mode is available and feature-flag fetching is off.

**I quit Claude Code and its tabs are still there. Is that a bug?**
No. On exit, or on a session switch with a command like `/resume`, Claude Code closes the session's tabs only if all of them are empty new tabs.